**`deniedPluginMcpServers` when unset or empty**

`deniedPluginMcpServers` is a Claude Desktop on 3P configuration key whose entries the app passes to Code sessions as a `deniedMcpServers` list in Claude Code managed settings. When the key is unset, the app sets no `deniedMcpServers` list at all. The result is the same when the key is present and its list is empty: no such list is supplied to the Code session.